Webflow's agent controls let a team set roles, approvals, page branches, and staging for its website. The Claude Marketplace listing for Webflow says these settings keep updates on-brand whether they come from humans or from agents. It also says that every change is traceable in the audit log. The listing's heading for the feature is "Build confidently with agent controls."